An organization that runs contract lifecycle management, matter management, or e-discovery systems may want Claude working inside them, and a company with its own legal product may want Claude built into it. Anthropic's Claude for legal teams page covers both cases. It says Claude can be embedded in a legal platform or product, or brought into those three types of system, by using the API or the Agent SDK.